Token counts measured on Claude Sonnet 5 carry over to its successor, which uses the same tokenizer. Input and output prices carry over too, at $2 and $10 per million tokens, while cache reads differ and cost $0.10 per million. Effort levels are recalibrated, with `high` as the default, and adaptive thinking is on unless changed. The successor is Claude Sonnet 5.5, a model with 1M context and 128K max output that Claude Platform continues to serve as the previous Sonnet.